**`forceLoginMethod: "gateway"` in Claude Code**

`forceLoginMethod: "gateway"` selects sign-in through the Claude apps gateway, a self-hosted gateway that signs developers in with the organization's identity provider.

```json
{
  "forceLoginMethod": "gateway"
}
```

The value selects gateway sign-in and does not restrict it. Since this sign-in doesn't authenticate against an Anthropic organization, `forceLoginOrgUUID` has no effect on it, and access is restricted in the gateway's identity provider. In a gateway deployment, neither `forceLoginMethod` nor `forceLoginOrgUUID` belongs in the settings that the gateway itself serves.